Customer-owned storage is the bucket your organization supplies for Enterprise Frontier Safeguards (EFS, beta) on Claude Platform on AWS, and the workspace's EFS status depends on it. Changing the bucket is allowed. Stopping use of the bucket is possible too, but the workspace then comes off EFS. Plan for each bucket to serve one Anthropic organization only.